`initialize_not_first` and `initialize_fields_not_delivered` are `startup_failure_reason` values in the TypeScript Agent SDK that explain a Claude Code startup refusal related to stdin. `initialize_not_first` (Claude Code v2.1.317 or later) means the first line on Claude Code's stdin wasn't the expected `initialize` control request, so a wrapper script that starts Claude Code must pass stdin through unchanged. `initialize_fields_not_delivered` (Agent SDK v0.3.345 or later) means Claude Code couldn't use the settings the SDK sent over stdin, such as when `settingsDelivery` is `'initialize'` and `--settings` is also passed in `extraArgs`.